**Design note: dates that matter when adopting Claude Fable 5.2**

*Context.* We are building a research agent that runs for hours and ends each session with a finished report. That matches what Claude Fable 5.2 is meant for: demanding reasoning and long-horizon agentic work, including multistep deep research and analysis delivered as a document, spreadsheet or deck. This note records the dates our design depends on.

*Lifecycle.* Anthropic released Claude Fable 5.2 on November 9, 2026. Its status is Active (latest), and retirement will not happen sooner than November 9, 2027. Counting from release, that gives at least one year of availability.

*Knowledge.* A reliable knowledge cutoff is the date through which a model's knowledge is most extensive and reliable. For Claude Fable 5.2 it is June 2026, and the training data cutoff is June 2026 as well. Both dates fall several months before the release date. For research topics later than June 2026, our agent will supply the material in the prompt.

*Alternatives.* The highest-priced model does not have the most recent knowledge. Claude Opus 5.6 and Claude Sonnet 5.6 have a reliable knowledge cutoff of October 2026, four months later than Claude Fable 5.2. Claude Haiku 5.5 matches Claude Fable 5.2 at June 2026.

*Claude Mythos 5.2.* This model shares Claude Fable 5.2's specifications and pricing and offers the same capabilities. Access is limited to organizations verified through one of Anthropic's verification programs, of which the Cyber Verification Program is an example. The routes in are an application to the program covering the use case or a conversation with the account team. We have no such verification, so the design targets Claude Fable 5.2.